# MultiVI and Multiome Data

A multiome experiment measures two things in the same cells at once: RNA-seq and ATAC-seq. Each measurement type is called a modality. RNA data records gene expression, and ATAC data records accessibility at features called peaks. Anthropic's bio-research plugin, kept in the knowledge-work-plugins repository on GitHub, includes a scvi-tools skill, and one of that skill's reference files covers joint analysis of the two modalities with MultiVI, a deep generative model for multiome data.

The reference credits MultiVI with four capabilities. The model learns a joint latent representation, a single set of coordinates per cell that spans RNA and ATAC. It handles missing modalities, meaning cells that have only RNA or only ATAC. It enables batch correction across experiments. It also supports imputation, the estimation of a modality that a cell lacks.

Handling of missing modalities is what allows a full multiome dataset, an RNA-only dataset and an ATAC-only dataset to be integrated together. Cells that have both measurements are labeled as paired in `mdata`, the MuData object that holds both modalities:

```python
mdata.obs['modality'] = 'paired'  # For cells with both
```

ATAC data should be missing or NaN for RNA-only cells, and RNA data should be missing or NaN for ATAC-only cells. According to the reference, MultiVI deals with this automatically during training.

Imputation then fills the gaps, with one method of the trained `model` for each direction:

```python
imputed_rna = model.get_normalized_expression(
    modality="rna"
)

imputed_atac = model.get_accessibility_estimates()
```

The first call imputes RNA expression for ATAC-only cells, which the reference notes is useful when integrating with ATAC-only datasets. The second imputes accessibility for RNA-only cells.